`execution_file` is an output of the Claude Code Base Action (`anthropics/claude-code-base-action`) that gives the path to a JSON file holding the Claude Code execution log. In that log the SDK writes top-level events, each with a `type`. Assistant text is not at the top level: it is nested under `message.content`, in blocks whose own `type` is `text`. The README's review script reads an assistant event's text this way:

```js
review = entry.message.content
  .filter((block) => block?.type === 'text' && typeof block.text === 'string')
  .map((block) => block.text)
  .join('\n');
```